**Q: I've done 1099s for years, and incorporated vendors usually don't need a 1099-NEC. I take it the tax-season-organizer skill just drops them from the list?**

It agrees with your general rule but does not drop them. The tax-season-organizer skill in Anthropic's small-business plugin notes that corporations, meaning an Inc., a Corp., or an LLC taxed as a C or S corp, generally do not need a 1099-NEC. Its guardrails call that exemption a judgment call, however. Claude is told to note that the exemption may apply and flag the payee for the accountant to confirm, instead of excluding the payee automatically.